**I generate SDK wrappers for Claude Managed Agents from a naming template (`create`, `stream` and so on). Any method names that won't fit the template?**

Two need special handling in the Managed Agents (beta) SDKs. The first is session resources, which are attached with `add` where you would expect `create`. The second affects Go alone: its event-streaming method is `StreamEvents`, not `Stream`, while Python and TypeScript call it `stream`.

```
Python / TypeScript: client.beta.sessions.resources.add
Go:                  client.Beta.Sessions.Resources.Add

Python / TypeScript: client.beta.sessions.events.stream
Go:                  client.Beta.Sessions.Events.StreamEvents
```

Thread events follow the same Go naming, `Sessions.Threads.Events.StreamEvents`, so apply that exception in both places.